**How many charts and tables go in the final initiating-coverage report?**

All 25-35 charts, and at least 12-20 tables. Those numbers come from Task 5 (Report Assembly), the final step of the initiating-coverage skill in the equity-research plugin of Anthropic's financial-services repository. Under that workflow, Claude is to embed every chart throughout the initiation report and to extract and include every table, with 12-20 tables stated as the minimum. The charts are the files produced in Task 4 of the skill. The workflow lists grouping charts at the end as a pitfall, since they must be interspersed with the text.